**`ANTHROPIC_WEBHOOK_SIGNING_KEY` (Claude Managed Agents webhooks, Go SDK)**

`ANTHROPIC_WEBHOOK_SIGNING_KEY` is the key for signature checks on Claude Managed Agents webhooks. The Anthropic Go SDK uses it inside the beta method `client.Beta.Webhooks.Unwrap`, which verifies a delivery's signature and parses the event. The key does not appear among the call's arguments, which are the raw body and the headers:

```go
event, err := client.Beta.Webhooks.Unwrap(rawBody, r.Header)
```

After the call, the handler switches on `event.Data.Type` to tell event types apart.